**Ambiguous TestDino project: which tool to call first**

Sometimes a user asks Claude for a project-specific TestDino action when it is unclear which project is meant, or when the project's identifier, `projectId`, is not yet known. The instruction for these cases is to begin with `health`, the TestDino tool that confirms connection status and project access. Where the project context is ambiguous, that call always precedes every other TestDino tool. This rule comes from `testdino-health`, a skill in the TestDino plugin in the anthropics/claude-plugins-community GitHub repository.